**Reclaiming unacknowledged work in a self-hosted environment**

Work items in a self-hosted environment on the Claude API that remain unacknowledged can be reclaimed once they pass an age threshold. That threshold is 5000 milliseconds, or five seconds, unless the poll request specifies another value of at least 1. The setting is the `reclaim_older_than_ms` query parameter on the beta Poll for Work endpoint. A ten-second threshold looks like this:

```
GET /v1/environments/{environment_id}/work/poll?reclaim_older_than_ms=10000
```

The SDKs and CLI provide a pre-built environment worker that polls this route without the developer invoking it.